Something looked wrong to the developer of a language-school comparison tool: Claude asked to read the second page while the first stayed in front, and he wasn't sure which one the tab summary would name.

In the browser use tool (`browser_toolset_20260801`), the API appends a Tab Context footer built from the application's `browser_state` block. Its first item names where the call ran: the call's `tab_id` input when there is one, otherwise the active tab. A call made with `tab_id` `tab-2` gives:

```text
Tab Context:
- Executed on tab_id: tab-2
- Available tabs:
  • tab_id tab-1: "Madrid courses" (https://example.com/madrid)
  • tab_id tab-2: "Seville courses" (https://example.com/seville)
```

Each tab line shows the ID, quoted title and URL. Unlike `list_tabs` output, no line has a `(current)` marker. When `tabs` is empty and the call had no `tab_id`, there is no tab to name, so no footer appears.